A site reliability engineer at a streaming service wants a nightly shell job that pulls every employee's Claude spending cap. The job runs in a minimal container that has cURL and nothing else, so he must build the HTTP request by hand.

His company is on Claude Enterprise, so the Spend Limits API supplies the data through `GET /v1/organizations/spend_limits/effective`. A cURL request to this API carries two headers. The `x-api-key` header holds the Enterprise Admin API key, which needs the `read:spend_limits` scope for a `GET`. The `anthropic-version` header goes alongside it and identifies the API version.

If he later rewrites the job with an Anthropic SDK or the `ant` CLI, the second header stops being his concern, because both send `anthropic-version` automatically.